The whiteboard at a grant-writing startup lists parts the team expects to build for its agent: somewhere to keep secrets, rules for what the agent may do, a spending cap per run, notes that outlast a run, and a scheduler.

Claude Managed Agents on Claude Models on Google Cloud (Anthropic managed) has beta features to evaluate against each line: vaults, permission policies, session budgets, memory stores and scheduled deployments. The other beta features include agent configurations, GitHub access, outcomes, event deltas, async tools, and multiagent orchestration with dynamic workflows and session threads.

For past proposals and outside tools, some Messages API features also work with Claude Managed Agents, such as the Files API and the MCP connector (beta). The **Availability** section of each feature's page gives the details. A team planning self-hosted sandboxes should first read the memory stores entry under "Features not supported".